**Q: Am I right that custom-connector needs no connector installed first? And what do I actually get out of it?**

You're right. The Claude for Manufacturing `custom-connector` skill requires no connector of its own. It reads whatever the target system exposes: an existing MCP server, a documented API, a database view, a Zapier connector, or a scheduled export. The output depends on which tier of its seven-tier access ladder the system actually supports. It produces one of these: setup instructions, a wrapper, a view definition, a Zap specification, or an export specification.